**`ANTHROPIC_API_KEY` and the Claude Code login prompt**

`ANTHROPIC_API_KEY` is an environment variable that can let Claude Code skip its login prompt. Two conditions apply: the variable is set, and the user approves the key when Claude Code asks whether to use it. Otherwise Claude Code prompts for login on first use. Claude subscription and Claude Console accounts complete that authentication in the browser, and Claude Code stores the login.